# Troubleshooting: Getting the Current Version of a Document with Claude Tag

## Problem: the saved link opens an old file

The pricing deck is recreated every quarter, and the link you bookmarked is two versions behind. Claude Tag can locate the current deck from Slack. Post this in the channel:

```text
@Claude find the latest pricing deck and post where it lives.
```

The same wording suits other documents that get recreated on a schedule: name the document, ask for the latest one, and ask where it is kept.

## Problem: you aren't sure Claude Tag can search where the deck is stored

**Cause to rule out.** Claude Tag can search Google Drive, Notion, Confluence and similar sources only when the Slack channel has a "Knowledge and docs" connection, the link that gives it access to those documents. Without a connection it can still answer questions from the channel's history alone, but it cannot search the document tool.

**Check.** Ask Claude Tag directly:

```text
@Claude what can you access from this channel?
```

**Fix.** When the tool that holds the deck is not among the channel's connections, an admin can add it. Once it is in place, post the request for the latest deck.

## Problem: you want to confirm the result

Every answer that Claude Tag finds in docs or channel history comes with the source behind it. Open that source to see what Claude read before you replace your saved link.